`mcp_servers` and `mcp_toolset` work as a pair in Claude Managed Agents. MCP (Model Context Protocol) servers expose standardized capabilities of third-party services, with Asana, GitHub and Linear as examples. At agent creation, `mcp_servers` declares the server to connect to, and an `mcp_toolset` entry in `tools` grants the agent access to that server's tools.

```json
{
  "mcp_servers": [
    { "type": "url", "name": "linear", "url": "https://mcp.linear.app/mcp" }
  ],
  "tools": [
    { "type": "mcp_toolset", "mcp_server_name": "linear" }
  ]
}
```